The chart reference in a Helm upgrade of a Claude Enterprise MCP tunnel carries both a version and a digest, in the form `tunnel:<chart-version>@<chart-digest>`. Run from the directory holding `values.yaml`, this command renders the verified chart:

```bash
helm template mcp-tunnel \
  oci://us-docker.pkg.dev/anthropic-public-registry/charts/tunnel:<chart-version>@<chart-digest> \
  -n mcp-tunnel \
  -f values.yaml > rendered.yaml
```

Each `image` in the output file must have a digest that was verified or built for this release. Otherwise the upgrade goes no further.